A coding bootcamp instructor wants a first Model Context Protocol (MCP) demo for her class, and she worries that setting up a database will eat the whole session.

The example server in the Claude Academy course "Introduction to Model Context Protocol" is a good model. It is a document management server written with version 1 of the MCP Python SDK, and it keeps every document in memory in a plain Python dictionary. Each key is a document ID and each value is that document's content. Two of its entries:

```python
docs = {
    "report.pdf": "The report details the state of a 20m condenser tower.",
    "plan.md": "The plan outlines the steps for the project's implementation."
}
```

The server offers two tools over this dictionary. `read_doc_contents` returns a document's content by ID, and `edit_document` updates a document by replacing one string with another.